`phone:master` is a classic Zoom OAuth scope described as "View and manage all sub accounts' Zoom Phone information". The classic scopes reference of the Zoom plugin for Claude, in the repository anthropics/knowledge-work-plugins, associates it with a long list of Zoom Phone APIs. The list mixes read operations, such as "Get device details" and "List phone users", with write operations, such as "Create a call queue", "Update a user's profile" and "Delete a device".